When the Java compiler rejects a misnamed method or class, it points at the offending member, which makes it a sufficient checker for code written against the Anthropic Java SDK for the Claude API. The error to watch for is `cannot find symbol`. Gather candidate names with `jar tf` or `javap`, write the script, and correct whatever the compiler flags. Avoid building a standalone reflection program to enumerate SDK members, because the initial build takes a long time and often gets backgrounded, which traps the work in a polling loop.